**`prefix_mismatch_behavior: "drop_block"`**

With `thinking.block_binding.prefix_mismatch_behavior` set to `"drop_block"`, the Claude API drops thinking blocks that fail the prefix check, and the request succeeds. A block fails when, for example, the system prompt changed after a model with preserved thinking such as Claude Opus 5.6 produced it. The dropped blocks aren't billed, but dropping them can still cost more. This value is available under the beta header `thinking-binding-controls-2026-08-01`. The `thinking` argument in the Python SDK looks like this:

```python
thinking={
    "type": "adaptive",
    "block_binding": {"prefix_mismatch_behavior": "drop_block"},
}
```